The async tools model check in Claude Managed Agents verifies that models support async tools, the feature that lets an agent keep working while tool calls run. A scheduled deployment gets the same check that session creation gets, at two moments. It runs when you turn `async_tools` on, and it runs again when you change the deployment's agent while the setting is on.